**I'm writing an onboarding cheat sheet for Python, TypeScript and C# teams. Is the tool-definition helper for Claude's tool runner named the same everywhere?**

No, each Anthropic SDK has its own. The tool runner is the beta feature that runs tools automatically when Claude calls them, and tools for it are defined this way:

- **Python:** the `@beta_tool` decorator, placed on a function with type hints and a docstring. With the async client, use `@beta_async_tool` on an `async def` function.
- **TypeScript:** `betaZodTool()`, which is recommended and needs Zod 3.25.0 or higher, or `betaTool()` for JSON Schema definitions. Input to a `betaTool()` tool isn't validated at runtime.
- **C#:** the `BetaRunnableTool` class, given a `Definition` with a JSON schema and a `Run` delegate.